**Questions and Answers on the Carta Cap Table Plugin**

*Where is the plugin found?*
It has a page in the Claude plugin marketplace on claude.com. The address is claude.com/marketplace/plugins/carta-cap-table, and the page carries the name Carta Cap Table.

*What does the plugin consist of?*
According to its listing, Carta Cap Table supplies skills and hooks. The listing gives querying as their job.

*Can it be used for questions about ownership and awards?*
The listing names cap tables, which are the records of who holds a company's equity, as the first thing the plugin queries. Equity grants come next on its list.

*Does it cover fundraising?*
Two of the named subjects concern raising money: financing rounds, and SAFEs (simple agreements for future equity, under which an investor receives equity later).

*What about valuation and payouts?*
The Carta Cap Table listing includes 409A valuations, which estimate the fair market value of a private company's common stock. It also names waterfall scenarios, models of how proceeds would be shared out among a company's holders.

*Are those six subjects everything it queries?*
The listing does not claim so. Its descriptions of the plugin close with "and more" after naming cap tables, grants, SAFEs, 409A valuations and either financing rounds or waterfall scenarios.

*What else does the marketplace page show?*
It includes a "View source" link for the plugin's source, and it displayed 501 installs.